**Q: How does Claude find out which tools my MCP server has? I'd love to see that request for myself, without going through Claude.**

When Claude connects to an MCP server, it sends a request with the method `tools/list`. You can send the identical request by hand. With a Streamable HTTP server built on the MCP TypeScript SDK running at `http://localhost:3000/mcp`, run this in another terminal:

```bash
curl -sS -X POST http://localhost:3000/mcp \
  -H 'Content-Type: application/json' \
  -H 'Accept: application/json, text/event-stream' \
  -d '{"jsonrpc":"2.0","id":2,"method":"tools/list","params":{}}'
```

The body is a JSON-RPC 2.0 message with empty `params`. Keep the `Accept` header, because this server rejects the request with `406 Not Acceptable` without it.